**Agent got paused by risk detection (self-hosted Claude Managed Agents). Who can unpause it, how, and will it stay unpaused?**

An administrator does it by opening the agent's page in the console on your server and clicking **Resume**.

It isn't guaranteed to stay that way. Risk detection keeps running checks on agent sessions, and with **Auto-pause** on, the next check can pause the same agent again. To understand the risk that was reported, go to the **Risk detection** page, select the risk and then a session, and read the finding, the evidence, and the recommended fix. Note also that resuming won't restore the session sandboxes that the pause ended.